A promotions moderator notices that blurry banners sail through. When the bonus amount can't be read, the team's script treats the blank as "not over the limit" and approves the ad.

The Python rule engine in the Claude Cookbook guide "Content policy enforcement with Claude" handles blanks with three-valued logic: a condition is true, false or unknown. A missing or null value evaluates to unknown, and unknowns propagate through `all`, `any` and `not` the way SQL propagates nulls. A rule that would fire but can't be confirmed yields `needs_review` instead of a confident verdict.

```python
from engine import evaluate

rules = [{"id": "bonus_cap_flag", "action": "flag",
          "when": {"field": "bonus_amount_usd", "op": "gt", "value": 1000}}]
print(evaluate(rules, {"bonus_amount_usd": None}).explain())
```

The decision here is NEEDS_REVIEW. For this to work, extraction fields are nullable on purpose, so that "couldn't tell" stays distinct from false. The bonus rule is synthetic.